# Administrator questions about Claude Code 2.1.329

All answers describe Claude Code 2.1.329, released November 19, 2026.

*A remote MCP server rejects our connections. Where is its reason shown?*
On the server's page in `/mcp`. The release added a "Server message" row there, which displays the JSON-RPC error message of a remote HTTP MCP server that refuses the connection.

*How can we tell whether a managed plugin marketplace is updating?*
Run `/status`. Its new "Marketplace auto-update" row names the managed marketplaces that get no automatic updates and gives the reason.

*Will anyone notice if the hooks in our managed settings fail to load?*
In Claude Desktop and other non-interactive hosts, this version added a warning in the conversation for that case. Separately, the trust dialog gained a warning that states where a folder's hooks are declared.

*Why does our gateway print a boxed message each time it starts?*
Its `access_control.allow_cidrs` setting is empty. The earlier start-up warning for that state was changed to a notice at every start, boxed in text logs, saying never to expose the gateway to the public internet.

*We export OpenTelemetry data. Can Code Mode, where scripts make tool calls, be turned on?*
Yes with events and metrics, and every tool call from the code sends its events. No with tracing, which still keeps Code Mode off.

*Does turning off telemetry keep Code Mode from starting?*
Not since 2.1.329. It also starts when telemetry, nonessential traffic or feature flags are off. Use managed settings to keep it off.